**`group_type` filter in List Workspace Rate Limits**

`group_type` is an optional query parameter of the Claude API's List Workspace Rate Limits endpoint. It filters the returned entries by the type of rate-limit group that they belong to. Six values are accepted: `"batch"`, `"files"`, `"model_group"`, `"skills"`, `"token_count"` and `"web_search"`. The example below asks for model groups only.

```bash
curl "https://api.anthropic.com/v1/organizations/workspaces/$WORKSPACE_ID/rate_limits?group_type=model_group" \
    -H 'anthropic-version: 2026-10-21' \
    -H "Authorization: Bearer $ANTHROPIC_API_KEY"
```